**The default branch in a plugin response parser**

A `switch` over a marketplace's `source` needs a fallback that accepts the unknown string rather than throwing. The same holds for code that inspects `reach`, component types, scan fields, or error codes. New values can show up at any moment, since every string value in the Plugins API for Claude Enterprise is open to additions. Its rule for unrecognized values is to handle them without failing.